`zod` and `@modelcontextprotocol/sdk` are handled differently by the two entries of the TypeScript Agent SDK. The root entry, `@anthropic-ai/claude-agent-sdk`, inlines its own copies of both. The `/core` entry, `@anthropic-ai/claude-agent-sdk/core` (SDK v0.3.282 or later), imports them from your `node_modules` at the version ranges that the SDK's `peerDependencies` declare. A bundle that already includes those libraries therefore doesn't carry a second copy when it uses `/core`.